The path prefix `/v1/organizations/claude_code/managed_settings/` is where the Claude API's beta organization endpoints for Claude Code managed settings are located. Three resources sit beneath it. The `configuration` resource holds the organization's managed settings mode and RBAC Group order, `rbac_groups` holds the managed settings of individual RBAC (role-based access control) Groups, and `rbac_group_default` holds the default managed settings.

```
/v1/organizations/claude_code/managed_settings/configuration
/v1/organizations/claude_code/managed_settings/rbac_groups
/v1/organizations/claude_code/managed_settings/rbac_group_default
```